A Python cloud-cleanup agent shows an operator each proposed deletion. When the operator says no, the loop appends the assistant message and a refusal:

```python
runner.append_messages(message, tool_results)
```

The storage bucket gets deleted anyway.

This is a take-over, where code denies a call by sending the assistant message and tool results itself from the Claude SDK tool runner (beta) loop. In Python and C# the tool function still runs after a take-over, so neither `runner.append_messages(...)` nor C#'s `runner.PushMessages(...)` blocks the action. Go has no take-over at all, because `AppendMessages` doesn't take over. In these three SDKs the approval check belongs inside the function: the delete function asks first and returns a "user declined" result instead of executing. In C# that gate goes in `Run`, and in Go it goes in the tool's handler.